Getting an iOS user into a Zoom Video SDK session with audio and video running takes five steps in the Zoom plugin's example: the token is fetched first, SDK initialization comes second, the delegate is assigned third, the join call is fourth, and starting audio and video comes last. One asynchronous, throwing Swift function performs the whole sequence, given a session name and a user name:

```swift
func joinSession(sessionName: String, userName: String) async throws
```

The example that defines this function is called the iOS Session Join Pattern, and it ships in the Zoom plugin for Claude in `anthropics/knowledge-work-plugins`.